**The meal planning prompt test: 3.92 to 7.86**

The meal planning prompt in Claude Academy's course Claude with Google Cloud's Vertex AI serves as a measured example of what specificity does. The prompt asks Claude for a one-day meal plan for an athlete. In testing, adding guidelines to it raised the evaluation score from 3.92 to 7.86, which more than doubled the score. These numbers come from that one prompt's test.